**Baseline run: coverage, storage and fingerprint**

The baseline run precedes the eval hill-climbing loop on a Claude-powered app. It executes the unmodified app across the full eval set, at the chosen rep count (the number of repeats per prompt), and is recorded in `baseline/` and in `_state.json`. An environment fingerprint is saved with it, made up of:

- repo commit
- lockfile hash
- local patches or stubs
- disabled tools
- model id